**Q: I'm packaging my agent as a single executable with `bun build --compile`. How do I get the Claude Agent SDK to use its native Claude Code binary from in there?**

Use the `@anthropic-ai/claude-agent-sdk/extract` export, which version 0.3.144 of the Claude Agent SDK for TypeScript added for `bun build --compile` consumers. The procedure has three steps:

1. Import the platform's native binary using the import attribute `with { type: 'file' }`.
2. Call `extractFromBunfs(binPath)` on that import, which copies the binary out of the compiled executable's virtual filesystem.
3. Pass the result to `options.pathToClaudeCodeExecutable`.

The SDK is then pointed at the extracted copy of the binary instead of the one inside the compiled executable's virtual filesystem.